# Troubleshooting: a Claude Code mod's colors are missing in the Desktop app

**Symptom.** A mod (a plugin whose code runs inside Claude Code) is meant to recolor the Code tab of the Claude Desktop app, but its colors never appear, or they appear and later vanish.

**Rule this out first.** With a third-party provider in place of a Claude account, Claude Desktop v5.11492.5 or earlier leaves the Code tab in its own colors. The checks below don't apply to that setup.

In every other setup, look at four causes.

**1. The version is old.** Update the Desktop app, restart it, and open a new local session in the Code tab. When Claude was the one who wrote the mod, request the mod again in that new session.

**2. The mod never loaded.** For a mod Claude wrote, check when such a mod loads. For one you wrote by hand, check that `.claude-plugin/plugin.json`, `hooks/hooks.json`, and `hooks/register.js` sit at the right paths, for example under `~/.claude/skills/paper/`.

**3. The theme was refused.** `makeColors` is the function that builds a theme from a few hex colors. Ask Claude to run the mod's `makeColors` call. Two results mean that the theme needs a fix: the call throws an error, or the `problems` list holds an entry beginning `Desktop won't paint this theme`. Have Claude repair the theme. If you installed the mod, pass Claude's findings to its author.

**4. Another `$.theme` call wiped the theme.** A call to `$.theme.set` or `$.theme.clear()` from any mod in the session removes what an earlier call applied: colors, backdrop, message style, and sound. Put all parts of your own theme in a single `$.theme.set` call, and keep only one theme-setting mod in use at a time.